**Wording an alert for posture differences**

*I've run drift detection for years, where a diff means someone edited the config. For Compliance API Security posture responses, I plan to open a ticket titled "setting modified" whenever a control's result differs from the previous run. Reasonable?*

The title claims more than the diff can prove. The Security posture endpoint evaluates every control again on each call, and a result can change while all settings stay untouched. An end date can come between your two runs, or Anthropic can change a recommended value. "Control result changed" is an accurate title. Attach both entries and both `evaluated_at` times, then let whoever takes the ticket establish whether a setting was edited.